Two Haiku models, four Sonnet models, seven Opus models and three Fable models add up to 16. That total is the number of Claude models a company can serve to its customers with Enterprise Frontier Safeguards (EFS) on two platforms whose support is identical, in beta and on the Messages API. A model supported on one of them is supported on the other, because a single list covers both. The platforms that share it are Claude Models on Google Cloud (Anthropic managed) and the Claude API.